# Troubleshooting: `a request with a running or late result needs an entry for the wait tool`

**Applies to:** Claude Messages API requests that use async tools.

**Symptom.** The API answers with a 400 `invalid_request_error` whose message includes `a request with a running or late result needs an entry for the wait tool`. The request is rejected before Claude is called.

**Cause.** `messages` hold a running result (a `tool_result` with `status: "running"`) or a late result (a `tool_result` that follows an earlier result of the same call), yet `tools` has no entry for the wait tool. Either kind of result is enough to make the request one that uses async tools, just as having the wait tool is.

**Fix.** Declare the wait tool in `tools`. Check two things first.

*Is there already a tool named `wait`?* A custom tool with that name is not the wait tool, and it doesn't satisfy the requirement. Give the custom tool a different name, update its earlier calls in `messages` to the new name, and only then add the wait tool.

*Is the conversation on a message thread?* A continue request can't send `tools`, so the wait tool can't be declared there. Replay the conversation in a new create request that declares it.

**A similar error with another cause.** The message `must leave the wait tool available after its last message` means that a mid-conversation tool change took the wait tool away. It follows from the rule that the wait tool stays available after the last message whenever `messages` contain a running or late result, even once all calls have ended.